**`This plan cannot be applied:` in `ant apply` output**

`This plan cannot be applied:` closes the plan, followed by a reason, when `ant apply` (`ant` CLI 1.30.0 or later) finds that a managed Claude API resource was edited, archived, or deleted somewhere other than its file, such as the Claude Console. The command then exits with `refusing to apply`. To proceed, add the flag that overwrites the outside edit or creates a replacement resource:

```bash
ant apply --force
```